**`prepareTagMode()` and prompt construction in Claude Code Action**

`prepareTagMode()`, from `src/modes/tag/`, builds the prompt in Claude Code Action's tag mode, the mode that responds to `@claude` mentions. It fetches GitHub data (`src/github/data/fetcher.ts`), formats it as markdown (`src/github/data/formatter.ts`) and writes it to a temp file via `createPrompt()`. The prompt includes the issue or PR body, comments, diff and CI status. Agent mode, prepared by `prepareAgentMode()` from `src/modes/agent/`, writes the user's prompt directly. The CLAUDE.md of anthropics/claude-code-action calls prompt construction the most important part of the action, since it is what Claude sees.